The diff mod, Claude Code's `/diff` pane plugin, handles restricted files as the built-in panel does. Files under a `Read` deny rule are left out and counted as read-denied. Files whose rules can't be checked are left out too and counted as not shown. Ask, the button that sends a file's hunks as context with the next prompt, attaches the files of the repository shown; for a file that may lie elsewhere, it says that the file can't be attached.